**Q: We've got a `client` usage tag defined in Claude Desktop on 3P. What do I query in our collector to get cost per client, and is the attribute different for tags set on chats?**

Sum the `claude_code.cost.usage` metric by `claude.project.client`. After you set up the export, your collector receives each tag value as an attribute named `claude.project.` followed by the tag's name, so a `team` tag would arrive as `claude.project.team`. The name doesn't change with where the tag was set: despite the word "project" in the prefix, the same attribute is used whether the tag is on a project, a chat, or a session. Usage tags are in beta and need Claude Desktop 18.57950.1 or later, or 19.28495.1 or later for tags on chats and sessions.